A dental practice manager notices that the clinic's search ads have carried the same wording for a long time. She also doubts that appointment requests are being counted correctly, and she wants to hear about any decision that only a person should make.

All three concerns appear in the listing for Adspirer Search Ads, a paid search plugin on the Claude marketplace. According to that listing, Adspirer "writes and refreshes responsive search ad copy, audits conversion tracking, and flags anything that needs a human call." Ad copy is the text of the ad, and conversion tracking is the measurement of actions people take after clicking. The plugin's tool list includes `audit_conversion_tracking`, which matches the audit function by name. Matters that need judgment are flagged for the user, so those calls stay with the manager.